**`tracer.start_as_current_span()` around a Claude call**

`tracer.start_as_current_span()` opens your own OpenTelemetry span, and an Anthropic Python SDK call made inside the `with` block emits its span as a child. In production the outer span is a request handler or background job.

```python
tracer = trace.get_tracer("otel-cookbook")
client = anthropic.Anthropic()

with tracer.start_as_current_span("answer_question"):
    reply = client.messages.create(
        model="claude-sonnet-5-5",
        max_tokens=200,
        messages=[{"role": "user", "content": "Why is the sky blue?"}],
    )
```

The `answer_question` span ends with status `UNSET` when your code sets none. Backends treat `UNSET` as success. SDK tracing is in beta, so span names can change.